**Q: I like strict typing, so I plan to model `product_surface` on Claude Compliance API local sessions as a closed enum that throws on anything unknown. Any reason not to?**

Yes, a closed enum will fail on valid data. `product_surface` names the product a local session ran in, with values such as `cowork`, `claude_code` and `office_agents/excel`, and new values appear as coverage expands. Unrecognized values should be treated as opaque, so keep them as strings and pass them through without throwing or guessing at their meaning.

The field's type is string or null. It is `null` when the surface was not recorded, which is a separate case from a value that your code doesn't know yet.